Two hours into a campaign, the host of an online tabletop game wants the AI narrator to adopt a darker tone. The app's workaround is to start over with rewritten instructions and paste in a plot summary, which players find jarring.

The narrator runs on Claude Managed Agents (beta, header `managed-agents-2026-04-01`), where the agent's configured `system` field, its standing instructions, is fixed for the lifetime of a session. A session update can't rewrite it, because only `tools` and `mcp_servers` can change after creation.

The developer can instead send a `system.message` event to the ongoing session. It appends system-level guidance, such as a note about the new tone, while the original `system` text remains in place. This works only on models that support the event. An entirely different `system` value requires an agent configuration override when a new session is created.